**Comparison: the Open Targets Platform and its Claude connector**

The Open Targets entry in the Claude marketplace describes a platform and a connector to that platform. The table separates what the listing attributes to each.

| | Open Targets Platform | Open Targets connector |
|---|---|---|
| Described as | A comprehensive tool | An MCP |
| Purpose | Supporting systematic identification and prioritisation of potential therapeutic drug targets | Accessing and interpreting the Platform's data and analyses |
| Means | Integration of publicly available datasets to build and score target-disease associations | A purpose-built interface and instructions |

Building and scoring associations between targets and diseases is, in the listing's account, the work of the Platform, and the datasets it integrates for that work are publicly available ones. The word "comprehensive" is the listing's own characterisation of the Platform.

The connector's side of the arrangement is a set of four named tools. Two carry the word "query" in their names: `query_open_targets_graphql` and `batch_query_open_targets_graphql`. The other two are `search_entities` and `get_open_targets_graphql_schema`.

A question about how potential drug targets are identified and prioritised, or about the data from which target-disease associations are scored, concerns the Open Targets Platform. A question about which tools are provided for Claude concerns the connector, and the answer is those four tools.